**Replacing a file in the Files API**

The Files API stores files for Claude API requests and identifies each one by a file ID. Because an uploaded file can't be edited, replacing one takes three steps in a fixed order:

1. Upload the new file and save its new file ID.
2. Switch your requests to the new file ID.
3. Delete the old file.

Deletion comes last because any request that still uses the old file ID fails with a 404 error once the old file is gone. A deleted file also can't be recovered.